The `type` field of the `efs_edc_20261119` attestation on a Claude user profile (beta `platform-efs-attestation-2026-11-05`) states how one of your customers qualified for zero data retention (ZDR). It is either `list` or `policy`:

```json
{"type": "list", "eligibility_list_id": "elst_..."}
```

```json
{"type": "policy"}
```

With `list`, `eligibility_list_id` holds the ID of the version of Anthropic's eligibility list that you matched the customer against. With `policy`, the customer meets criteria that Anthropic approved in writing. An organization that has to name a list version gets a `400` error if it sends `policy`.